Access Transparency is permanent once it turns on. Its job is to record access by Anthropic personnel to the data within its coverage. On Claude Platform on AWS it comes up when you set up Enterprise Frontier Safeguards (EFS, in beta), so read about it before accepting the EFS terms. Ask your Anthropic account team if you need to know which of your organizations and workspaces already have it.